# Troubleshooting: an MCP App view requests a display mode and doesn't move

**Symptom.** In Claude on the web or Claude Desktop, your MCP App view (a rendered instance of your app's UI) calls `app.requestDisplayMode` from the MCP Apps SDK. Nothing throws, but the view stays put.

**Why there's no error.** The SDK sends `ui/request-display-mode`, and the call resolves with the mode that Claude set even when Claude refuses. Log the result in your TypeScript handler and compare it with what you asked for:

```ts
const { mode } = await app.requestDisplayMode({ mode: "fullscreen" });
console.log(mode, app.getHostContext()?.availableDisplayModes);
```

A `mode` that differs from the request means that Claude refused. Check requirements such as these.

**No recent click or key press.** A `fullscreen` request needs a recent press inside the view. Requests sent as the view loads, or from a timer, are refused. Move the call directly into a click or key handler.

**No focus.** The view must have focus as well. If the button that requests `fullscreen` cancels `mousedown`, remove the cancellation.

**Claude doesn't offer the mode.** The requested value has to appear in `hostContext.availableDisplayModes`. Claude lists `inline` and `fullscreen` there, except where views can't leave the conversation, such as a chat in its own Claude Desktop window. In those places the list holds only `inline`. Read the list before showing your own button.

**A prompt is open.** Requesting `inline` is how a view that supports `inline` goes back to the conversation. Claude refuses that request from the side panel for as long as an approval or sign-in prompt is open.